**Two ways to share a Grafana dashboard over the API**

To pass along a dashboard link with its time range fixed, a caller sends just the path, such as `d/abc/my-dash?from=...&to=...`, without the host, and gets back `uid` and `url`. That is `POST /api/short-urls`. To create a snapshot instead, a caller submits the dashboard JSON as `dashboard` together with `expires` (seconds) and the boolean `external`, and receives a share key from `POST /api/snapshots`. Both calls are described in the grafana-api skill of Anthropic's `grafana` plugin.